Coinbase faced unpredictable spikes in trading volume and customer inquiries, and so needed a flexible AI solution, Anthropic's case study reports. The solution had to automate routine inquiries, assist human agents, improve help center functionality, scale rapidly to handle demand surges, and maintain strict security and compliance standards. Varsha Mahadevan, Senior Engineering Manager at Coinbase, said of the crypto economy, "Traffic patterns are volatile, with sudden and intense spikes in activity." In Mahadevan's account, this demanded a solution that prioritized high availability.